**I see `requestOptions` used twice in PHP examples of client-side refusal fallback for Claude. Is that a duplicate?**

Each use carries a different part of the setup. Client-side refusal fallback lets the Anthropic PHP SDK retry refused `->beta->messages` calls on providers without server-side fallback support. The client receives the middleware, and each conversation's state object is passed under its own key:

```php
// given to the client
requestOptions: ['middleware' => [new RefusalFallbackMiddleware([['model' => 'claude-opus-4-8']])]]

// one new BetaFallbackState() per conversation
requestOptions: ['fallbackState' => $state]
```

Write the model as your provider's model ID for it. Both classes live in `Anthropic\Lib\Middleware`. This setup doesn't apply to `MantleClient` or `Foundry\Client`, where you write the retry yourself.